**Switching back without losing the session**

Deep into a long refactoring conversation, Yuki notices that the helpers Claude names keep launching as independent team members. She wants ordinary helpers that simply report back, and she dreads restarting.

The cause is Claude Code's experimental agent teams feature: while it is enabled, a subagent (a helper working within one session) that Claude names launches as a teammate. Turning agent teams off fixes this. Yuki sets the variable to `0` in `settings.json`:

```json
{
  "env": {
    "CLAUDE_CODE_EXPERIMENTAL_AGENT_TEAMS": "0"
  }
}
```

Her conversation can continue, with no new session. Claude Code reapplies settings-file `env` values to the running session when the file is saved, and it rereads the variable each time Claude spawns a subagent. The next subagent that Claude names launches as a subagent, provided that project, local, `--settings` or managed settings don't set the variable to `1`.